**Q: I've read that the Claude Security plugin's patch script validates its input record. Apart from the checks on claim confidence, what kinds of mistakes make it stop?**

`patch_artifacts.py`, in the Claude Security plugin for Claude Code, refuses the `patches.json` fix record, exiting with code 1 and naming the field, in cases that include these:

- A unit id is malformed, or a status is unknown.
- `attempts` is missing on a written or declined unit, is not a whole number, or is 0 on a written unit.
- An attack path has an unknown kind or no text.
- A declined unit has no reason.
- A required `F<n>.diff` is missing or holds no `diff --git` section.
- The record names a unit id that `--prepare` did not lay out in `findings/`.